**We ship a Mac app that relies on App Attest. Which of the bigger Claude models can it call?**

On January 5, 2027, apps that use App Attest became able to call Claude Opus 5.6 and Claude Fable models. The change covered macOS apps as well as iOS apps, so your Mac app falls within it.

For choosing between them, Claude Opus 5.6 (`claude-opus-5-6`) is the suggested starting point for most workloads. Claude Fable 5.2 (`claude-fable-5-2`) is meant for demanding reasoning and long-horizon agentic work, or for cases where your evals on Claude Opus 5.6 at higher effort still fall short. If your organization uses zero data retention, check the data retention requirements before you choose either model.